After a brief network outage, the maintainer of a weather station dashboard noticed something odd. Ordinary calls to Claude had recovered by themselves, while the sensor export uploads had failed on the first attempt. The Ruby upload code passes an open handle straight to `anthropic.files.upload`.

That handle explains the difference. The Anthropic Ruby SDK accepts a raw `IO` descriptor for a file upload, but doing so disables retries. The library can't tell whether the descriptor is a file or a pipe, and a pipe cannot be rewound to send the data again.

Since the exports sit on disk, the fix is to pass a `Pathname` instead of the raw descriptor:

```ruby
require "pathname"

anthropic = Anthropic::Client.new
file_metadata = anthropic.files.upload(file: Pathname("/path/to/file"))
```

Raw contents or a `StringIO` are the other accepted alternatives. By default, the SDK retries connection errors up to two times.